Monday's fundraising digest for a charity arrived on time but without any donation totals. The deployment log showed that the payment provider's token had been saved successfully, and the agent's run had finished. The token, it turned out, had been revoked a week earlier.

A successful save proves nothing about the secret. Claude Managed Agents stores vault credentials exactly as provided and does not validate them until session runtime. An invalid credential shows up during the session as an authentication error or a downstream error. That error is emitted, but it does not block the session from continuing, which is how the digest could still be produced.

The developer should have the application watch for those emitted errors and not treat a completed session as proof that the credential worked. The fix is an update to the credential's secret value.